**What records does the litigation-legal plugin keep, and can I change my setup answers afterwards?**

According to the orientation given in its `/cold-start-interview` skill, the plugin maintains four things: a practice profile covering risk calibration, privilege conventions and house style; a matter ledger named `_log.yaml`; per-matter files such as chronologies, hold notices, histories and privilege logs; and a work-product archive. What it learns about you, including your role, your risk calibration or case theory, your dispute landscape or production setup and your house conventions, is written to a plain-text file that the plugin reads every time. The orientation also says, "Everything you answer can be changed later."